After a workbook is copied, renamed, or moved to another folder, the earlier conversation is only offered, and the option that brings it back is Continue. With the original workbook under its original name and folder, the latest conversation returns on its own along with a notice, and the option for beginning again is New chat. Both options belong to the Claude pane in Claude for Excel, the Excel add-in for Pro, Max, Team, and Enterprise plans.